Claude Platform's beta headers open access to experimental features and new model capabilities before those become part of the standard API. A developer who wants such a feature sends the header value tied to it. Context editing, which clears selected tool results and thinking blocks from conversation history on `/v1/messages`, is one example. Its required beta header is this value:

```text
context-management-2025-06-27
```